**The `content` list in a Claude API response with citations**

`content` in a Claude API response with citations enabled is a list of several `text` blocks rather than one string. A block that makes a claim from a document carries a `citations` array describing the supporting passage. Other blocks, such as an introduction, a `"\n\n"` separator or an uncited remark, are plain `text` blocks with no citations. This excerpt comes from the Claude Cookbook citations notebook, which uses `claude-sonnet-5-5`:

```json
{
  "content": [
    {"type": "text", "text": "\n\n"},
    {
      "type": "text",
      "text": "Points have an expiration period of 12 months from the date they are earned.",
      "citations": [
        {
          "type": "char_location",
          "cited_text": "Points expire 12 months after they are earned. ",
          "document_title": "Loyalty Program Details"
        }
      ]
    }
  ]
}
```